Four open questions sit in a draft email, and the developer of an eye-care chain's exam-summary tool can't decide who should receive it. The tool calls Claude through Microsoft Foundry, and she has a contact at Microsoft and one at Anthropic.

The right recipient depends on the question.

Either the Anthropic account team or the Microsoft seller can take these:
- What are this Azure subscription's retention settings?
- Can legacy zero data retention (Legacy ZDR) be enabled? It's available to eligible customers, subject to Anthropic's approval.

These go to the Anthropic account team:
- A request for the HIPAA configuration, a subscription-level requirement of HIPAA readiness, the arrangement for protected health information (PHI).
- Whether the chain qualifies to use Covered Models with zero data retention. Those models otherwise require 30-day retention.

Because exam summaries contain PHI, she can drop the Legacy ZDR request: HIPAA readiness doesn't need it as well.